Lucia distributes a large Claude Code plugin as a zip file. Her download link passes through a short link, a tracking hop and several storage redirects, and she wants to know what will survive when users install it.

A marketplace entry that points to a zip uses an `archive` plugin source, and Claude Code downloads the file from her server under fixed limits. The zip can be up to 256 MiB. The server gets 120 seconds to respond. No more than five redirects are allowed, and every redirect target must use `https://` and can't be a loopback, link-local or cloud-metadata host. Past any of these limits, the download fails.

Lucia should count the hops in her chain, cut them to five or fewer, confirm each is `https://`, and keep the zip within 256 MiB.